Some mornings, a solar installer's tooling inventory comes up a page short. It lists the sessions that employees ran on their own machines, and its author wrote the loop to log any failure and move to the next page. The log shows this 503 from the Compliance API:

```text
The local-sessions index is temporarily unavailable. Try again shortly.
```

This `overloaded_error` comes from the local session endpoints, which cover sessions run on users' machines. It means that session listings are briefly unavailable because of load or a backend condition, and it is transient. The failed request returned no data, so the `page` cursor (the token marking the position in the results) must not advance. The loop should resend the request with the same `page` value, using exponential backoff that starts at 1 second and doubles up to 60 seconds.